A vending-machine operator's Go service opens one agent conversation per delivery route each morning, ahead of the drivers' first messages. Its health check expects every new conversation to be working at once and flags them all as stuck.

Nothing is stuck. A Claude Managed Agents (beta) session created without initial events starts in the `idle` status, which means that the agent is waiting for input such as a user message. For sessions opened early on purpose, `idle` is the expected starting point, and the health check should accept it.

The creation field involved is `initial_events`, and its spelling depends on the SDK. Go and C# call it `InitialEvents`, while Java and PHP call it `initialEvents`. A Go developer searching the codebase to see whether it was supplied should look for `InitialEvents`. The status alone also doesn't mark finished work, because a brand-new session can show `idle` too.